**From an envelope ID to a readable contract**

Reading a particular contract held in DocuSign takes two steps in the contract-review skill of Anthropic's Small Business plugin. First Claude requests the full details of the envelope, identifying it by its `envelopeId`. After that it downloads the document so the text can be read. The call for the first step, as the skill's reference file `docusign-fetch.md` specifies, is the DocuSign MCP connector's `getEnvelope` tool.